Go code that reaches the Claude API by raw HTTP, or through a client other than the Anthropic SDK, can still link API spans to its own OpenTelemetry trace. The program places the trace context of its active span in the outgoing request headers itself. With `ctx` carrying the span and `req` as the request, the method to call is `Inject` on `propagation.TraceContext{}`.

```go
propagation.TraceContext{}.Inject(ctx, propagation.HeaderCarrier(req.Header))
```